Two deletions, database first and session volumes second, permanently remove agents, sessions and their files from the development Docker Compose stack of self-hosted Claude Managed Agents. Check your project name before starting, because another stack's data can be erased by mistake. With a custom name, set `COMPOSE_PROJECT_NAME` to it with `export`, and replace the `cma-server` that follows `project=` with the same name. The database goes with `docker compose down --remove-orphans -v`, and the session volumes go with this command:

```bash
docker volume rm $(docker volume ls -q --filter label=cma-server.project=cma-server)
```